Before screening procedures can be conducted in a trial that has no separate screening consent, participants must have signed the study consent itself. The protocol is also expected to say whether such a separate consent exists. These instructions come from FDA-Clinical-Protocol-Template.md, an asset of the clinical-trial-protocol skill in Anthropic's anthropics/healthcare GitHub repository, under Section 10.1.1, Informed Consent Process.